**`interrupted`, `isImage` and `backgroundTaskId` (Bash tool output)**

Alongside `stdout` and `stderr`, the output of Claude Code's built-in `Bash` tool has three more keys in the Python Agent SDK. `interrupted` is a boolean that says whether the command was interrupted. `isImage` is an optional boolean indicating whether `stdout` contains image data. `backgroundTaskId` is an optional string holding the background task's ID if the command is running in the background.

```python
{
    # ...
    "interrupted": bool,
    "isImage": bool | None,
    "backgroundTaskId": str | None,
}
```